An IT administrator wants his team's plugin to react on its own at certain moments, for example by loading background information when a session opens. He is unsure what he has to decide.

In plugin terms that is a hook, something that happens automatically on an event. The create-cowork-plugin skill in Anthropic's knowledge-work-plugins repository, which calls hooks rare in Cowork, gives Claude three design questions for them in Phase 3. The first is which events to use, such as PreToolUse, PostToolUse, Stop or SessionStart. The second is the behavior: validate, block, modify or add context. The third is whether the hook is prompt-based, meaning driven by an LLM, or command-based, meaning a deterministic script. Claude waits for his answers, since this phase aims to settle ambiguities before implementation.